At a game studio, a tools programmer wants upload rules for claude.ai that differ by team: artists may attach almost anything, while contractors get tighter limits. She is about to build a lookup that guesses who uploaded what.

File checks, an Inference hooks beta for Claude Enterprise organizations, already send this context. The request that reaches the organization's AI security server is called a file frame, and it holds:

- The file's metadata and sensitivity labels
- The member's ID, email address and group names, each when available
- The app that the member used
- The conversation ID, if the app sends one

Her server can read the group names in the file frame and allow or deny the upload accordingly. The member details and the conversation ID aren't always present, so her rules need a defined outcome for frames that lack them.